**A coworker keeps mentioning "the four principles" from a Claude Academy course about working with agents as a team. What are they?**

They come from "Building Effective Human Agent Teams (Beta)" on Claude Academy, which names four principles of healthy human-agent teams:

1. Clear roles
2. A written north star
3. Gradual release
4. The right information access

Applying these four is one of the course's stated learning outcomes, so by the end you should be able to put them to use and not only list them. They belong to the course's larger subject, which is preparing a team to move from single-player AI (AI as a helper for one's tasks) to multiplayer AI (humans and agents working as a team).